Mandatory 30-day data retention is what separates the two 5.6 models on Claude Platform. It applies to Claude Opus 5.6, where an organization can use zero data retention only if Anthropic has authorized that for the model. It does not apply to Claude Sonnet 5.6. The remaining items on the list of changes that came with Claude Opus 5.6, such as the history-editing check enforced for every account, hold for the Sonnet model as well.